Marcus, a paralegal, intends to shift his chats into the firm's Claude workspace today and return next quarter to collect whatever got left in his old account. That order is backwards.

Under a Claude Enterprise domain claim, choosing "Bring what you can" moves eligible data and then closes the personal account. The account will be deleted, along with anything that didn't move, per Anthropic's data retention practices. This can't be undone, so leftovers such as custom skills or Claude Docs need saving before he confirms. Everything that did move stays in the organization's workspace.

Timing differs for one group. If Marcus subscribed through the Apple App Store, his personal account closes a few weeks after he moves, and then it's deleted per the same data retention practices.